In the current lineup, Claude Haiku 5.5 pairs a 1M-token context window with a 128K-token max output on the synchronous Messages API. It supports adaptive thinking, which lets the model decide how much to think, and its `effort` parameter defaults to `medium` on the Claude API. Its reliable knowledge cutoff is June 2026. Pricing is quoted as a starting point: from $0.10 per million input tokens and $0.50 per million output tokens.